**So if I have Claude draft an email through the Common Room plugin, it's meant to use my own name and details instead of something generic, correct?**

Correct. The plugin's `Me` context guide tells Claude to use the user's name, title and role to personalize outreach and briefings. Those details come from the `Me` object, Common Room's representation of the currently authenticated user. The guide offers two examples of what personalization looks like: using your name in drafted emails, which is the case you describe, and referencing your territory in a weekly brief. The instruction applies to briefings as much as it does to outbound messages.